Some Claude API work is collected by checking back for results, a pattern called polling. An integration built this way includes code that sends the requests in the expected format and code that polls for the outcome. This is how the Claude batch API works, and its endpoints and request format are set out under Batch Processing at `https://platform.claude.com/docs/en/build-with-claude/batch-processing.md`.